A bank's customer support bot runs on Claude Opus 4.8 with a long system prompt full of product rules. Thinking is enabled with `thinking: {type: "adaptive"}`, and the team finds that the model pauses to think even for questions about branch hours.

Large or complex system prompts can lead Claude Opus 4.8 to think more often than a team wants. What triggers adaptive thinking is steerable, so guidance in the prompt can rein it in:

```text
Thinking adds latency and should only be used when it will meaningfully improve answer quality — typically for problems that require multistep reasoning. When in doubt, respond directly.
```

This wording names the cost of thinking, marks multistep problems as the typical case that justifies it, and sets direct answers as the fallback. The team should measure how the change affects performance, covering harder questions as well as the easy ones.